Two different failures show up in the logs of a menu-translation service moments after a restaurant group disconnects it, and the on-call engineer opens two separate incidents.

They can share one cause. With Linked billing, the beta Claude Platform feature that bills an app's usage to a customer's Claude organization, requests billed to a customer whose connection has ended are typically refused within about 10 seconds. The error is `user_profile_billing_not_authorized`. That timing holds when the app still exists and no new connection has replaced the ended one. A request that carries the ended connection's access token can get a `401 authentication_error` instead.

The service's error handling should allow for both results when it works out whether a customer's connection has ended, rather than looking only for the billing error.